`DocumentBlockParamSource` is the union that says where a document's content comes from in the Claude C# SDK. It is the type of the source on `DocumentBlockParam`, the block used for PDF and document input. Its five members are `Base64PdfSource`, `UrlPdfSource`, `PlainTextSource`, `ContentBlockSource` and `FileDocumentSource`. One of them is assigned to the block's `Source` property.

```csharp
new DocumentBlockParam { Source = new Base64PdfSource { Data = base64String } }
```